Verification Portal links connect an AWS account on Amazon Bedrock, or a Google Cloud project on Claude Models on Google Cloud (Google managed), to the Anthropic organization that creates your user profiles, the records that represent your end customers. The portal turns down any account or project that is already linked to another organization. Since you can't unlink an account or project yourself, decide which organization will hold your user profiles before you make the first link.